`workspace_id`, set in an Anthropic Terraform provider block for Claude Managed Agents on Amazon Bedrock, names an Amazon Bedrock project. That platform also has its own resource types, each with `bedrock` in its name: `anthropic_beta_bedrock_agent` for an agent, `anthropic_beta_bedrock_memory_store` for a memory store, and `anthropic_beta_bedrock_memory` for a memory. The data sources of these three types are usable on the platform as well.